To verify the infrastructure it generates, the coding agent in Anthropic's archived AWS re:Invent 2025 demo is required to write two kinds of AWS CDK (Cloud Development Kit) tests. Assertions cover least-privilege IAM roles, CORS on API Gateway, Lambda's runtime, memory and timeout, and DynamoDB's key schema and global secondary indexes. A snapshot compares `cdk synth` output with a known-good template. Synthesis is validated with:

```bash
cd infrastructure && npx cdk synth
```

The tests run with:

```bash
cd infrastructure && npm test
```

The Canopy build plan, `prompts/canopy/BUILD_PLAN.md`, places these tests in `infrastructure/test/`.